Keeping tenants apart, minimizing agent context, and preserving the integrity of sessions and work queues are jobs Anthropic performs wherever an agent runs. Hardening an image, locking down a runtime, limiting network traffic, guarding keys and managing data on your own machines are jobs Anthropic does not take over when the sandbox is yours. This two-party split is the shared responsibility model, and it applies to self-hosted sandbox environments in Claude Managed Agents, which is in beta.